# Glossary: names you meet in the SDK browser and computer toolsets

The entries below cover the beta browser and computer toolset classes in Anthropic's Python and TypeScript SDKs. TypeScript spellings appear in parentheses where they differ.

**Member.** One tool within a toolset, such as `navigate` for the browser or `screenshot` for the computer.

**Constructor option.** A setting fixed when an instance is created. Neither class lets you change one later. The computer class has three: `configs`, `confirm`, and `tool_configs` (`toolConfigs`). The browser class adds `url_policy` (`urlPolicy`), `file_policy` (`filePolicy`), and the state report.

**`configs`.** Determines which members are enabled.

**`tool_configs` (`toolConfigs`).** Holds fields for the toolset's entry in `tools`, with `cache_control` as one example. Despite the similar name, enabling members is the job of `configs`.

**`file_policy` (`filePolicy`).** Browser only. Sets the upload roots and the exposure of download paths.

**`confirm`.** The callable that approves or refuses each call, accepted by both classes. On a computer call it is handed the tool and the tool's input but never the screen, so a click's coordinates don't reveal what the click does.

**State report.** Browser only. Python supplies it through the `_browser_state` method and TypeScript through the `browserState` option. Approvals rely on the latest report, which may be out of date, because the page can change afterward and the SDK runs the call without rechecking the page.

**`toolset_name` (`toolsetName` on a TypeScript instance).** The value `browser` or `computer`. Each call carries a `toolset_name`, which identifies the instance that should handle it.

**`tool_result` (`toolResult`).** What a hand-written loop uses to answer a call when the tool runner isn't running the loop. Use it on the instance whose toolset name equals the call's `toolset_name`.